**My task needs a login. How do I use Claude's browser use tool safely when it has to be signed in?**

Use a dedicated low-privilege account for the session, and keep human confirmation on any action that changes the account. That is the approach for the `browser_toolset_20260801` toolset when a task can't avoid a logged-in session; otherwise, the browser should have a fresh profile that holds no credentials.

The threat is prompt injection: text on a webpage that tries to give Claude instructions and divert it from your task. Isolate Claude from sensitive data and actions so that a successful injection can reach less. A dedicated account with few privileges narrows that reach, and the confirmation step puts a person in front of account changes.